A Claude Code plugin command that truly needs every tool one Model Context Protocol (MCP) server offers does not have to list them individually. That need is also the only case in which the plugin-dev toolkit's tool-usage reference endorses the shortcut, which it says to use sparingly. The shortcut is a wildcard: an asterisk in place of the tool name in the command's `allowed-tools` frontmatter, shown here for an Asana server.

```markdown
---
allowed-tools: ["mcp__plugin_asana_asana__*"]
---
```